**Our CI runs `terraform apply` nightly across the repo. What could go wrong while we retire the EFS bucket on Google Cloud?**

Two things. The setup file for Enterprise Frontier Safeguards (EFS, in beta) customer-owned storage defines Anthropic's grants on your bucket, and a `terraform apply` of it creates those grants again. Stop any pipeline from applying the file before you remove the grants.

The second trap is stopping it the wrong way, by deleting the file from the repo. Without the file, Terraform plans to destroy everything still in the state, and `prevent_destroy` no longer stops it. Keep the setup file together with its state, and turn off the job that applies it.